A consultant has finished a folder of instructions and templates that lets Claude follow a client's brand rules. The client is waiting for it, and the consultant wonders whether handing over the loose folder is the end of the job.

According to the skill-creator skill in Anthropic's anthropics/financial-services GitHub repository, one more step is required. A skill is a package made of a SKILL.md file and optional bundled resources, and Step 5 of its creation process is packaging. Once development is complete, the skill must be turned into a distributable .skill file, and that file is what gets shared with the user.

The consultant runs the packaging script on the folder:

```bash
scripts/package_skill.py <path/to/skill-folder>
```

Packaging validates the skill first, to ensure that it meets all requirements, before any file is produced for the client.